**Q: Two people join my team next week and I'd love to give them a guide to how I use Claude Code, without writing it from scratch. Anything built in?**

Try the `/team-onboarding` command, which was added in Claude Code 2.1.101 on April 10, 2026. It generates a ramp-up guide for teammates:

```
/team-onboarding
```

The guide is built from your local Claude Code usage, so it draws on how you have been working with the tool. Since local usage is the input, run it on the machine where you normally use Claude Code, then review the result before passing it to your new teammates.